# Worked example: three more ambitious versions of one experiment

AI Fluency for Scientists (beta), on Claude Academy, is meant for working life scientists, whether bench, computational or clinical, and it assumes no AI experience. This example follows an imagined bench scientist through its "Think more ambitiously" exercise.

**The starting idea.** She plans to test whether one gene knockout slows the growth of a cell line.

**The request.** She asks Claude for three versions of the experiment, each ambitious in one of the ways that the course names.

| Kind of ambition | What it asks | Applied to her experiment |
|---|---|---|
| Altitude | What outcome is the work really for, and what would pursuing it directly look like? | What larger result is the knockout meant to serve? |
| Depth | What is the most thorough version, done as the best person in the world would do it? | How would that person run this growth study? |
| Range | Which other fields' methods would change what's possible? | What could she borrow from outside cell biology? |

**The reading.** The exercise does not ask her to accept the suggestions. She pictures a colleague proposing the same three ideas and sorts her reactions into what she likes and what she would push back on.

**The feedback.** Suppose she finds the depth version promising and doubts the range version. She might write:

```
I like the thorough version and want to develop it. I'd push back on the
borrowed method, because I don't see how it fits our cell line.
```

**The last step.** She sends this feedback to Claude and reads what it says. The exercise is complete only after this exchange.